**Who does what when the oncall-kit is installed**

Phase 4 (Install) of the oncall-setup skill in Anthropic's oncall-kit repository divides the work among the humans on the team, Claude, and the team's existing alerting. The phase only works from the Slack channel. Routines are the channel's standing work, such as the weekly handoff report.

| Job | Who handles it |
|---|---|
| `/invite @Claude` to the on-call channel and each alert channel to be watched | A human |
| Adding the repo to the channel's access bundle | An Owner |
| Pasting each routine into the channel | A human |
| Creating the routine registry and keeping it current | Claude |
| Listing the channel's standing work back at the final gate | Claude |
| Detecting incidents | The team's deterministic alerting |

Humans do the pasting because routines belong to the channel and its members, who should see exactly what any standing work says before it is installed.

The registry is a channel canvas, or a pinned message where canvases aren't available, titled "Standing work in this channel". For every routine it gives the name, schedule, one-line purpose, live-or-shadow status and last-changed date. The skill tells Claude to update it whenever standing work changes, so that someone joining the channel can see at a glance what is running.

Detection is not handed to Claude, and the kit has no detection routine to install. If a service is launching without alerts, Claude proposes starter rules per `templates/routines.md` instead.

Later changes are split as well. At the final gate Claude reminds the team that changing when or where a routine runs means editing it in the channel, while changing how it works or its policy means a PR to the repo.